Write and start, execute in the background, pass results along, read the outcome: four steps, handled by three actors in Claude Managed Agents (beta). The session's agent writes the multi-agent program and starts it. The server runs it. The program moves results between agents and named stages called phases. The session's agent then reads what was done and may reply to you or launch another run, although this closing turn is sometimes delayed and sometimes absent. The execution that these steps describe is a workflow run.